An overnight job at Ravi's agricultural analytics company uploads revised skill files to the Claude API, and when it fails the alert says only "request failed". Ravi, the on-call administrator, wants the alert to show which specific problem occurred.

The Create Skill Version endpoint (`POST /v1/skills/{skill_id}/versions`) reports specific codes in `error.details.error_code` of the response body. These five come with HTTP status 400:

- `claude_code_key_creator_not_member`
- `cmek_key_disabled`
- `cmek_key_network_blocked`
- `organization_on_hold`
- `storage_quota_exceeded`

A sixth code, `cmek_context_unavailable`, comes with HTTP status 503. Since five codes share status 400, the status alone cannot separate them, so Ravi adds the `error_code` value to the alert. The endpoint can also return the general HTTP errors, and his job keeps a fallback branch for those.